A spreadsheet assistant lets users correct a figure in a message they sent several turns ago, and removing that button isn't an option this quarter. On Claude Sonnet 5.6, returned thinking blocks are checked against everything before them, so by default the edit causes a 400 error.

Send the `thinking-binding-controls-2026-08-01` beta header with this setting, and keep it until the conversation ends:

```json
"thinking": {
  "type": "adaptive",
  "block_binding": { "prefix_mismatch_behavior": "drop_block" }
}
```

The field is `prefixMismatchBehavior` in Java and PHP, and `PrefixMismatchBehavior` in C# and Go. The Claude API then drops the thinking blocks that fail the check and lists them in the response's top-level `input_transformations` array (`inputTransformations` in Java and PHP, `InputTransformations` in C# and Go).

Dropping blocks can raise output tokens, so `"drop_block"` is a stopgap while the team makes its conversations append-only.